**Upgrading a long-running coding agent from Claude Opus 5.5**

A team whose agent writes code over long sessions, or handles knowledge work, is running the kind of workload Claude Opus 5.6 targets. Its settings for thinking, effort, and tool choice don't have to be rewritten, because whatever Claude Opus 5.5 takes in those three areas is accepted by Claude Opus 5.6 too. The model ID is `claude-opus-5-6`. On a cloud platform, the first step is confirming the model ID and setup for that platform.